Only two situations let a reviewer of the Anthropic SDK for Ruby raise an absent check. One involves a value on which a security or permission question turns. The other is a read into an error body that might not be an object and would otherwise throw, with the fields it reads still passed along unchanged. Beyond these, absent client-side validation, absent runtime checks on API responses and absent runtime type checks on input covered by the caller's types go unreported, and proposing them for idiom or robustness is ruled out. The instruction is in the anthropics/anthropic-sdk-ruby REVIEW.md.